A bakery chain wants Claude to read incoming customer reviews on a delivery marketplace's merchant dashboard, which requires signing in. The quickest option is the owner's login, which can also edit menus and change account settings.

Reviews are text written by strangers, so they can carry a prompt injection, meaning instructions planted in page content to divert the model. Models supported by the browser use tool (`browser_toolset_20260801`), such as `claude-opus-5-5`, sometimes follow such instructions even when they conflict with the developer's. The defense is to limit what an injection can reach by isolating Claude from sensitive data and actions.

Since this task can't avoid a logged-in session, create a dedicated low-privilege account for the agent instead of lending it the owner's. Keep human confirmation on account-changing actions, checked in your executor (the code that runs Claude's calls) before each call.